The discovery guide of the build-connector skill in Anthropic's small-business plugin states that "An honest no with a workaround is more useful than a fragile screen-scraping build the owner cannot maintain." Its sample reply concerns an on-premise system with no API and no Zapier listing. The reply offers two workarounds: a manual CSV export that the owner drops weekly, or a scheduled report that emails a PDF automatically but is messier to parse. It closes with a recommendation:

```
The CSV is more reliable. Want to try that?
```